For auto-renewal, a launch review has to verify which provision applies: NY GBL § 527-a for consumers or GOL § 5-903 for B2B services. ROSCA and CA ARL are listed with them. The surrounding list adds state sweepstakes/promotions law, CAN-SPAM, TCPA (with Shaken/Stir for calls), the Green Guides, the Made-in-USA rule and FTC Act § 5. These regimes form the consumer/retail/marketing sector overlay of the launch-review skill in the product-legal plugin, part of Anthropic's claude-for-legal repository.